**Q: New to this. I'm porting a UI-generation prompt from an earlier Claude model to a current one, and I'd love the pages to have animations and interactive bits. Do I have to say so?**

Yes, say so. When you migrate to current Claude models (Claude 4.6 and later, for example), request specific features explicitly. Animations and interactive elements are two such features: if you want them, ask for them in the prompt. Instead of only asking for a landing page, write something like "Build a landing page with animated section transitions and an interactive pricing toggle." Go through your existing prompt, list the features you hope to see in the generated interface, and add each one to the prompt by name.